**Any closing reminders worth adding when a Claude prompt asks it to screen a whole stack of user messages?**

Three. A batch content moderation prompt for the Claude API, meaning one prompt that holds many messages plus the unsafe categories and a JSON response format, ends with these notes:

```
Important Notes:
- Remember to analyze every message for a violation.
- Select any number of violations that reasonably apply.
- Do not include markdown formatting or code fences in your response.
```

The first asks for full coverage of the batch. The second leaves the count of violations open rather than fixing it at one. The third concerns the format: your Python code passes the reply text straight to `json.loads`, so you want bare JSON with no markdown around it. Place the notes after the JSON format description, at the end of the user prompt.